**`$$`, `os.getpid()` and `process.pid` in Claude Code status line caches**

`$$` in Bash, `os.getpid()` in Python and `process.pid` in Node.js are process-based identifiers, and none of them belongs in the cache filename of a Claude Code status line script. The status line is the bar at the bottom of Claude Code that shows the output of a script you configure. These values change every time that script is invoked, so a filename built from one of them defeats the cache. Build the name from `session_id` in the JSON input instead.